**Q: I heard Claude Cowork is isolated, so it can't really touch anything of mine. Does that mean I can connect whatever I like?**

That reads too much into it. Session isolation means Claude's work runs in an isolated environment on Anthropic's servers, apart from your computer and your network. Shell commands and any code Claude writes execute inside that environment.

What this protects is your computer. It doesn't narrow what Claude can read or do through access you've granted. If you connect a local folder, Claude can read and write files in it, and it can take real actions on your behalf. Choose what you connect with that in mind, and review Claude's planned actions before letting it proceed, particularly with sensitive files.